**Building a warehouse table for `chat_cowork_unified_metrics.sessions`. Which columns need to be nullable?**

This object comes from List User Activity (`GET /v1/organizations/analytics/users`, Claude Enterprise, `read:analytics` scope) and covers Cowork session activity while Chat and Cowork unified was on.

Six fields are always numbers: `action_count`, `artifacts_created_count`, `connectors_used_count`, `dispatch_turn_count`, `message_count` and `skills_used_count`.

The rest can be null: `plugins_used_count`; the distinct counts `distinct_connectors_used_count`, `distinct_plugins_used_count`, `distinct_session_count` and `distinct_skills_used_count`; and the file-edit counts `edit_tool_count`, `file_edit_count`, `multi_edit_tool_count`, `notebook_edit_tool_count`, `write_tool_count` and `sessions_with_file_edits_count`.

Plan for the parent too: `chat_cowork_unified_metrics` can itself be null, and it is left out of the response where Chat and Cowork unified is not available.